Reading and changing the Cisco/Polycom room account setting in Zoom are split across classic OAuth scopes, according to the scope reference in the Zoom plugin for Claude (anthropics/knowledge-work-plugins). For Get Cisco/Polycom Room Account Setting, the matching admin scope is `crc_account:read:admin`. For Update Cisco/Polycom Room Account Setting, it is `crc_account:write:admin`. Viewing and managing that setting for all sub accounts, with both Get and Update, falls under `crc_account:master`. The `crc` prefix stands for Conference Room Connector.